**`image.registry` in the `cma-sandboxes` Helm chart**

`image.registry` points the `cma-sandboxes` chart at a registry that holds your own images. The chart runs a sandbox pod per session for Claude Managed Agents (beta) on Kubernetes, and custom images are how agents get extra tools such as Python or Git. Before setting the value, build both images from the `anthropics/anthropic-cli` repository at the release's tag. Push them as `cma-dispatcher` and `cma-sandbox`, each tagged with the chart's version. Any pinned image digests must be the digests of the images you built.